The `claude-pr-steward-watching` label is what to look for after you comment `@claude steward` on a github.com pull request to start Claude Code's PR Steward. If your comment got a 👀 reaction but the label didn't follow, check that the command is at the start of a top-level comment. When the placement is right, move on to the other reasons PR Steward may not start, such as a draft pull request, a fork, or a setting that keeps it off.